A coordinator at a community coding school has two chores after graduation. One announcement graphic must fit every social network the school uses, and each graduate on a long roster needs a certificate bearing their own name.

Claude can handle both through the Orshot connector, which generates images, PDFs and video from templates. For the announcement, Orshot's Smart Resize feature resizes one design to every social format in a single call, so the coordinator does not rebuild the layout for each format.

For the certificates, Claude can batch render personalized variations, producing many versions of a template with different data in each. Certificates for a list of names is the example that Orshot's own listing gives. The coordinator asks Claude to apply Smart Resize to the announcement, then provides the roster and asks for a batch render.